Units, age and pace are what a slow-selling item brings when inventory-operations hands it over inside the merchant agent of Anthropic's commerce-agents repository. Those three are joined by a fourth input, the margin room shown in pricing context from `get_pricing_context`. Claude then tells the operator what direction the figures suggest, and no markdown is staged unless the operator chooses it. This handover procedure is part of the pricing-promotions skill.